**Why a non-lawyer is stopped before signing**

Signing binds the company to the whole agreement, so a user who is not a lawyer is warned of that and asked whether an attorney has reviewed the deal. Only an explicit yes lets the process continue. The user's role is read from `## Who's using this` in the commercial-legal plugin's CLAUDE.md, and the check runs before a signature envelope is generated or the agreement is routed for countersignature. Claude gets this gate from the `vendor-agreement-review` skill in Anthropic's claude-for-legal repository.